**Empty fallback list versus empty `betas` list**

The fallback list and `betas` are two options of the Claude SDKs' client-side refusal fallback middleware (beta), and emptying them does different things.

| Emptied option | SDKs | Effect |
| --- | --- | --- |
| Fallback list | All with the middleware | The middleware is off |
| `betas` | Python, TypeScript, C#, Java, Ruby | No betas are sent, and refusals have no credit token |

Go and PHP have no `betas` option, so only the first row applies to them.